**Briefing: AI adoption in life sciences and the case for Claude Science**

*The adoption picture.* Anthropic's Claude Science product guide opens with figures from Deloitte's 2026 Life Sciences Outlook, which surveyed 280 leaders in biopharma and medtech. Of those leaders, 78% expected AI to play a central role in driving major change that year. Daily practice lagged behind the expectation: just 14% said that AI tools were fully implemented in their daily workflows, and a further 40% were still working toward that point.

*Anthropic's reading of who leads.* The guide argues that having the most compute or the biggest bioinformatics team does not explain which labs and R&D organizations are pulling ahead. In its view, the leaders are the ones that have "collapsed the distance between a scientist's question and a defensible result." All other organizations, it says, still pay a "toil tax" on every experiment, and the gap between the two groups compounds.

*The product.* Anthropic presents Claude Science, which is in beta, as its answer. Claude Science is an application for every digital step of life science. It is built to run next to the scientist's data and to produce results that can be traced, reproduced, and defended. Its intended use is research, and it is not designed for clinical or diagnostic decision-making.

*What the guide contains.* It explains which Claude surface, meaning which product in the Claude family, to reach for and when. It then treats deployment of Claude Science inside a research organization in depth, with customer examples and a rollout roadmap. One caveat applies throughout: items highlighted as being on Anthropic's roadmap are subject to change and do not represent a commitment.